A token for Amazon Bedrock has just reached the developer of a pottery-studio booking bot. Her terminal is already full of settings from other Claude projects, and she wants a one-line test that really goes to Bedrock.

The `ant` CLI takes the bearer token (a substitute for AWS credentials) and the region from two environment variables:

```bash
AWS_BEARER_TOKEN_BEDROCK="your-bearer-token" \
  ANTHROPIC_BEDROCK_REGION=us-west-2 \
  ant messages create \
    --model us.anthropic.claude-opus-5-6 \
    --max-tokens 1024 \
    --message '{role: user, content: "Hello!"}'
```

Her leftover settings are the risk. `ANTHROPIC_API_KEY`, `ANTHROPIC_AUTH_TOKEN`, an `ant` profile, Workload Identity Federation variables and other cloud platforms' settings all outrank the region and can route the request somewhere else, so they must be unset. Running `ant auth status` with the same region should show the `Bedrock` row as `(active)`.

Claude Opus 5.6 is a Covered Model with a data retention requirement to meet first. Models numbered 4.6 or lower need `anthropic_version` set to `bedrock-2023-05-31` in a request body on stdin.